The create-from-scratch operations in the Claude for Manufacturing CAD adapter number six: create sketch, extrude, hole/cut, fillet, chamfer and read back. Sketch dimensions come from the drawing, each with its view and zone. Holes and cuts may be through, blind or counterbored. Fillet edges are read back to confirm that the right ones took the radius. A "break all edges" note becomes a chamfer set cited to the note. Read back returns bodies, bounding box and volume, which are checked against a hand calculation from the drawing.